**I've set up plenty of connectors, and I assumed No Cows just reads from the board and can't change anything. Is that correct?**

No, that assumption is mistaken. The No Cows listing in the Claude plugin marketplace warns that some of the plugin's tools post, publish, close, delete or change access, and that they do so in two places: on the no-cows board and in Forgejo. It also states one limit, which is that none of the tools moves money. For the tool-by-tool detail, the listing points to the README section titled "What this server's tools can do", which lists each one.